Mei's logistics company keeps its mobile client and its billing service in one repository. The billing developers have strict rules about rounding, and the mobile developers don't want automated pull request comments applying those rules to their screens.

With Code Review for Claude Code (Team and Enterprise plans, not available with zero data retention enabled), placement solves this. Code Review reads `CLAUDE.md` guidance files at every level of the directory hierarchy, and rules in a subdirectory's `CLAUDE.md` apply only to files under that path. Mei arranges the repository like this:

```
CLAUDE.md
billing/CLAUDE.md
mobile/CLAUDE.md
```

The rounding rules go in `billing/CLAUDE.md`, so they govern only files under `billing/`. When a GitHub pull request introduces a new violation there, Code Review reports it as a nit, meaning a minor issue that is worth fixing but doesn't block the merge.